A redacted thinking block is one of two reasoning-related block types that a Claude response can contain; the other is the thinking block. Working with them involves summaries, signatures, streaming, and sending them back in later requests. By default the response leaves out the text of the thinking. Setting `display` to `"summarized"` fills each thinking block with a readable summary at the same cost, as in this Python call to Claude Opus 5.6:

```python
import anthropic

client = anthropic.Anthropic()

response = client.messages.create(
    model="claude-opus-5-6",
    max_tokens=16000,
    thinking={"type": "adaptive", "display": "summarized"},
    messages=[{"role": "user", "content": "Is 391 a prime number?"}],
)

for block in response.content:
    if block.type == "thinking":
        print(block.thinking)
```